A bakery owner with several linked tools wants a quick read on whether his business is growing, without a report interrupted by technical complaints when one tool misbehaves. The growth-pulse skill in Anthropic's Small Business plugin handles this with its parallel-pull rule. Every connector call goes out in one batch, since the pulse routinely touches five or six systems.

When a call fails, Claude records the failure internally and lists it once in the appendix. It never surfaces a connector error in the middle of the brief. The skill's reason is that "the owner asked about growth, not about integrations." If the bakery's Square call fails, the body of his brief carries no error message, and he finds the failure noted a single time in the appendix.